**Where the Claude apps gateway sends Mantle requests**

The address `https://bedrock-mantle.<region>.api.aws/anthropic` is the default destination for Mantle traffic from a Claude apps gateway. With `us-east-1`, for instance, it becomes `https://bedrock-mantle.us-east-1.api.aws/anthropic`. The placeholder is filled from the `mantle` upstream's mandatory `region` field. An operator who needs another address can override it, provided the URL still ends in `/anthropic`, through the optional `base_url` field. Mantle upstreams work only when all gateway replicas run Claude Code v2.1.283 or later.